A teacher reading a differentiated English language arts plan first meets a header stating the standard word for word, the grade, the strand code (RL, RI, W, SL or L), the duration, the curriculum and any learner needs. The plan then moves through the learning objective, an overview, the tier design, the formative check, the anchor activity and flexible grouping. Two "Why this works" entries each justify a single tier design choice, and Next Steps closes the document. This sequence is the outline for `teacher_plan` in the ELA reference of `k12-lesson-differentiation`, a skill in anthropics/k12-teacher-skills on GitHub.